Searching her company's old repositories for a way to let Claude run terminal commands, a developer at a restaurant ordering startup finds a prototype that declares a tool type ending in `20241022` and attaches an extra header. She considers reusing it for a new menu import agent.

That prototype uses `bash_20241022`, the older version of the Claude API's bash tool, through which Claude requests shell commands that the application runs. This version works only with the October 2024 Claude Sonnet 3.5 model, which is retired. Requests that use it need the header `anthropic-beta: computer-use-2024-10-22`, and the SDK exposes it solely in its beta namespace.

For the new agent she should declare the current version, which all current Claude models accept without a beta header:

```json
{"type": "bash_20250124", "name": "bash"}
```